A community manager for a game studio is checking how Claude joins conversations in each Slack channel. He wants to separate channels that have their own choice saved from channels that have none saved yet.

The `anthropic_beta_claude_tag_slack_channels` data source, part of the public beta Anthropic Terraform provider, answers through `items.sources.reply_mode`. A reply mode is how Claude takes part in a channel. When the channel stores one, `sources.reply_mode` names the channel as the source. When the data source is read with `include_inherited=true` and the channel has no stored mode, the source is `default`.

Only a channel stores a reply mode, and no settings level passes one on. With none stored, Claude follows the mode chosen in Slack, if one was, and otherwise `automatic`.

```hcl
data "anthropic_beta_claude_tag_slack_channels" "studio" {
  slack_workspace_id = "T0123ABCD"
  include_inherited  = true
}
```